**A `400` or `422` with only the gateway's text**

A `400` or `422` that contains only your LLM gateway's own wording, in place of the provider's thinking-block rejection on a model with preserved thinking, can make a Claude Desktop on 3P session send the request two more times. This holds in Claude Desktop 18.19841.1 or later. If either extra request succeeds, the user sees only the reply. The session doesn't make these two attempts in every case, so the gateway should keep forwarding the rejection unchanged.